The Design plugin for Claude Cowork accelerates design workflows across the range from exploration to pixel-perfect specs. It covers six areas of work: critique, design system management, UX writing, accessibility audits, research synthesis and dev handoff. The plugin ships with skills, such as /design-handoff and /research-synthesis, that serve as a starting point for this work.